How often should a cheap model check in with an expensive one? A developer at a museum-ticketing startup has a Claude Haiku 4.5 agent handling both multi-file features and quick jobs, such as fixing the typo a linter just reported. Her draft rule says "check in every three steps."

With the beta advisor tool (`advisor_20260301`), the executor model decides when to consult the advisor model, steered by the system prompt. Anthropic's alternative block for Haiku on predominantly coding or write-task workloads ties frequency to the task's shape:

```text
On tasks longer than a few steps, call advisor at least once before committing to an approach and once before declaring done. On short reactive tasks where the next action is dictated by tool output you just read, you don't need to keep calling -- the advisor adds most of its value on the first call, before the approach crystallizes.
```

Features get at least two calls. The typo fix needs no repeats, though the block still requires a call before the first edit.